# Support thread: empty `attested_by` and `comment` in Security posture results

**Developer:** I call the Compliance API endpoint `GET /v1/compliance/organizations/{organization_id}/security_posture`. One control returns this attestation, which is the record of a person's verdict on the control. Why is half of it empty?

```json
{
  "state": "in_force",
  "attested_at": "2026-10-20T15:04:00.220114Z",
  "comment": null,
  "attested_by": null
}
```

**Engineer:** Check the scopes on your Compliance Access Key first. A key with only `read:compliance_org_data` can call the endpoint, but `attested_by` needs `read:compliance_user_data` or `read:org_audit`. With one of those, you can receive an object whose `type` is `user_actor` and whose `user_id` starts with `user_`.

**Developer:** So the extra scope guarantees a user ID?

**Engineer:** No. The field remains `null` when the person's account has been deleted or is being deleted, and also when the endpoint does not return who attested for that organization.

**Developer:** And the comment? Did the person write nothing?

**Engineer:** This object alone cannot tell you. Read the top-level `comments_status`. Any value other than `available` makes `comment` `null` whether or not a note exists. When it is `available`, `null` means that no comment was saved, and a saved one runs to at most 2,000 characters. You do have `attested_at`, the RFC 3339 UTC time at which the attestation was made.

**Developer:** Other controls have `"attestation": null` outright. I planned to list those as never attested.

**Engineer:** That list would be wrong, because the response leaves some attestations out. On automatic controls, the only kind it shows is an accepted risk. The Activity Feed also records the omitted kinds, so look there before concluding that nobody attested.